**Design note: what Claude Code tells Claude in Code Mode and after a refused call**

Two Claude Code releases from late November 2026 adjusted what Claude is told about its situation and what it checks before acting.

The first concerns Code Mode, a Claude Code mode in which a session holds script variables. Version 2.1.331 (November 23, 2026) added Code Mode support in terminal sessions on four platforms: Amazon Bedrock, Google Cloud's Agent Platform, Microsoft Foundry and Claude Platform on AWS. Two days later, 2.1.332 (November 25, 2026) dealt with resuming. The earlier script variables are gone when a Code Mode session resumes, and the release made Claude Code tell Claude so up front.

Version 2.1.332 also improved three habits of Claude in Code Mode. It was made to confirm before discarding worktree changes, to read artifact files before publishing them, and to update an existing artifact instead of creating a second one.

The other adjustment concerns hooks. A `PermissionDenied` hook can answer a refused tool call with `retry: true`. Version 2.1.331 changed the message that this value passes to Claude: make the refused call again only if the user asked for that call. A hook author should therefore read `retry: true` as a conditional instruction. It does not tell Claude to repeat a call that the user never requested.